**Reasoning summaries: a default on Claude Opus 4.6, 4.5 and 4.1, opt-in on Claude Opus 5.6**

Reasoning summaries come without an extra setting on Claude Opus 4.6, 4.5 and 4.1 whenever thinking is turned on. Claude Opus 5.6 changes the default: its `thinking` blocks are returned empty. A Messages API request has to ask for the summaries through the `display` field of `thinking`, as in this Python value, which also returns summaries of progress updates (longer text between tool calls) mixed in with the reasoning:

```python
thinking = {"type": "adaptive", "display": "summarized"}
```